If an agent asks for a page that its fetch tool's own list excludes, Claude Managed Agents tells the agent so through an error result. Take a `web_fetch` entry with `"allowed_domains": ["arxiv.org"]` and a request for a URL on `docs.example.com`: the call does not return the page. A client reading the session's events sees an `agent.tool_result` whose `is_error` is `true`, and the reason named in its content is `url_not_allowed`.